# Porting guide: moving budget removal from Python to other Claude Managed Agents SDKs

A service written against the Python SDK for Claude Managed Agents (beta) lifts the spending cap from a session with this call:

```python
client.beta.sessions.update(session.id, budget=None)
```

The request carries an explicit `"budget": null`, and a port has to send that same null. Four targets translate almost word for word:

- TypeScript: `budget: null`
- Ruby: `budget: nil`
- C#: `Budget = null`
- CLI: `--budget null`

Four others use a dedicated form:

- Go: `Budget: param.NullStruct[anthropic.BetaManagedAgentsBudgetLimitParam]()`
- Java: `.budget(Optional.empty())`
- Rust: `.budget(Nullable::Null)`
- PHP: `requestOptions: ['extraBodyParams' => ['budget' => null]]`

## Behavior to preserve

**The call restarts work.** If the session paused because it reached its cap, removing the budget resumes it automatically. The ported code needs no extra step to get the agent going.

**The call cannot be reversed.** An update accepts a non-null `budget` only when the session has a budget at that moment. After removal the session stays uncapped, just like a session that was created without a budget and can never be given one. Each test of the ported code therefore needs a fresh session created with a budget.

**A reversible option exists.** Sending a new `max_list_cost` also resumes paused work and leaves a cap in place. The amount is in cents, so "500" is $5, and it must be strictly greater than the list cost that the session has consumed so far. Any confirmation prompt that guarded the Python removal belongs in the ported version too.